Guests at a hotel chain text a concierge bot, and each request to Claude Haiku 4.5 repeats a 100,000-token property guide. The developer has been trimming sections from the guide to save money, since sending it at the base input price of $1 per million tokens (MTok) costs $0.10 every time.

Prompt caching fits this case: the repeated content is written to a cache and later read from it. On Claude Haiku 4.5, the rates are:

- 5-minute cache write: $1.25 / MTok
- 1-hour cache write: $2 / MTok
- Cache read: $0.10 / MTok

Writing the guide costs $0.125 or $0.20, and each read costs $0.01. A read here is 10% of the base input price, but that percentage differs by model, so it should be looked up again after any switch.